**The `review-pr-ci` Slash Command in Claude Cookbooks**

Anthropic's GitHub repository anthropics/claude-cookbooks, a collection of code and guides for developers building with Claude, includes a slash command stored at `.claude/commands/review-pr-ci.md`. The file holds instructions for reviewing a pull request and posting the review to GitHub. It is designed for CI and automated environments, and its frontmatter describes it as "Review a pull request and post the review to GitHub (CI/automated use)". Its one input, `$ARGUMENTS`, is the number of the pull request (PR) to review.

The work proceeds in four steps:

1. Gather PR context.
2. Review the code changes.
3. Determine the review outcome.
4. Post the review to GitHub.

The first step collects the pull request's details and its diff, meaning the set of changes it proposes. The command tells Claude to run two `gh` commands, with the PR number substituted for `$ARGUMENTS`:

```
gh pr view $ARGUMENTS
gh pr diff $ARGUMENTS
```

The second step delegates the analysis. Claude is instructed to use the Task tool with `subagent_type: "code-reviewer"` and to pass that agent the diff and the changed files for a thorough review. The code-reviewer agent examines five areas: code quality and best practices, potential bugs or issues, security concerns, performance considerations, and documentation and comments.

Those findings feed the last two steps. Claude picks a review action based on what the code review turned up, and then publishes the written review on the pull request.